**Clean finish, empty summary: retry or carry on?**

*Claude Opus 5.6, `display` set to `"summarized"`. One thinking block has no text, yet the answer looks complete. Should I treat the response as corrupt and rerun it?*

An empty block alone doesn't mean corruption. Claude Opus 5.6 and Claude Sonnet 5.6 can return an empty thinking block under `"summarized"`, even in a response that ends normally.

Look at the stop reason first. It shows whether a refusal or the output limit cut the reasoning off, and a `stop_reason` of `max_tokens` means thinking and text together reached the limit.

When you continue the conversation on the Claude API, keep the block. An empty thinking block that has a signature is valid, and you send it back like any other block.